On a Tuesday afternoon, a wedding-speech generator begins rejecting every order. The logs show HTTP 400 and `invalid_request_error` from the Claude API, so the developer spends an hour hunting for malformed requests that aren't there.

Reading the error message would have settled it. When usage reaches a spend limit that the organization set for itself, a monthly cost ceiling chosen in the Claude Console, the Claude API answers with exactly this status and error type. The message begins with one of two phrases:

```text
You have reached your specified API usage limits
You have reached your specified workspace API usage limits
```

The second phrase appears when the limit belongs to a workspace. The message also says when access resumes. To take orders again before that time, the developer raises the limit or removes it.